A farm-equipment manufacturer keeps firmware for every tractor model in its own GitHub repository, and its script for granting Claude access in Slack breaks when it adds entry 1,001.

That script calls Update Bundle Repositories in the Claude Tag API (beta, header `experimental-claude-tag-2026-10-21`, Claude Enterprise organizations only). A Bundle is a package of instructions and access that attaches to Slack channels or workspaces. When an update adds an entry, the list receiving it may hold no more than 1,000 distinct entries; past that, the response is `400` with `repository_limit_exceeded`.

If Claude should reach everything in one GitHub organization, a single `owner/*` entry such as `acme/*` uses one slot of the 1,000. In the write access list, it can't sit beside named repositories of the same owner, so remove those. Updates that add nothing aren't subject to the repository limits.